Platform and security teams that need to see what AI agents do, attribute each action and control it are addressed directly in a Claude Marketplace listing. Its answer is that every agent action carries an identity, a policy path and an audit record. The product described this way is GitLab, where teams orchestrate Claude-powered agents through GitLab Duo Agent Platform.